The Diagnostic Page Pattern example for the Zoom Probe SDK, part of the Zoom plugin for Claude, chooses device IDs by searching the `devices.devices` list for the first entry of each `kind`. A `kind` of `"videoinput"` marks a camera, `"audioinput"` a microphone and `"audiooutput"` a speaker. If nothing is found, the camera and microphone IDs become `"default"`. No such fallback is given for the speaker ID.

```javascript
const cameraId = devices.devices?.find((d) => d.kind === "videoinput")?.deviceId || "default";
const micId = devices.devices?.find((d) => d.kind === "audioinput")?.deviceId || "default";
const speakerId = devices.devices?.find((d) => d.kind === "audiooutput")?.deviceId;
```